An engineering manager has a team member who wants to send a fix to Anthropic's Go library. Before approving, she asks under what terms the submitted code would be shared.

The library is the Anthropic SDK for Go, and the answer is in the CONTRIBUTING.md file of the anthropics/anthropic-sdk-go repository on GitHub. It reads: "By contributing to this repository, you agree that your contributions are licensed under the Apache License, Version 2.0". In that wording, the agreement comes from the act of contributing, so the fix would be licensed under the Apache License, Version 2.0 once her colleague contributes it. The statement points to the repository's `LICENSE` file, which is where the manager can look to read the license.